**Q: A colleague told me that disabling Anthropic's Compliance API wipes the event history it has collected so far. Is that right?**

Your colleague is mistaken. Turning the Compliance API off leaves previously recorded events in place; none of them are deleted by the change. What stops is the recording of new activity, and that recording resumes once the Compliance API is turned back on. Keep the two effects apart: the history captured before the switch-off survives, while activity that isn't recorded during the off period can't be recovered later. After re-enabling, you have the earlier events, a gap, and then new events.